# Design note: what a settings dashboard can learn from the activity feed

A dashboard that summarizes organization changes from the Compliance API (`GET /v1/compliance/activities`) can show only what each activity type records. The four types below offer different kinds of detail, and the display for each should match.

**Resulting state.** `org_model_router_updated` is written when an administrator turns the model router for unified Chat and Cowork on or off for an organization or a role. Its boolean `enabled` states whether the router is now on for that organization or role. One exception needs handling: `enabled` is false when the router is selected for the built-in Admin, Owner and Primary Owner roles through `enabled_for_admins` or `enabled_for_owners`.

**Effect on members.** `org_model_default_updated` records an administrator's change to a default model setting. Its boolean `override_user_selection` deserves a column of its own. When it is true, the default is enforced as fixed, and members' own model selections are reset as each new conversation starts.

**A change without its value.** `org_office_agents_otlp_settings_updated` reports that the export settings for Office agents OpenTelemetry monitoring were updated. The optional `new_otlp_protocol` field may be displayed when present. The export endpoint is never part of the record, so the dashboard should have no endpoint address column and should show the kind of change from `otlp_endpoint_change` instead.

**A reference to an item.** `org_library_submission_withdrawn` marks a pending submission to the organization library that was withdrawn before any reviewer decided on it. `source_plugin_id` identifies the member's own skill or plugin, and `source_plugin_version_id` identifies the version that had been submitted. The dashboard should show the row as withdrawn and keep it apart from denials, which are recorded as `org_library_submission_resolved`.